**Q: What kinds of things does auto mode in Claude Code actually stop?**

Auto is the hands-off permission mode in Claude Code, where a separate classifier model reviews most actions before they run. It is designed to block moves that go beyond your request, for example:

- Deploying to production or running production migrations
- Force pushing
- Piping downloaded code directly into a shell
- Sending sensitive data to external endpoints
- Irreversibly destroying files that were already there before the session began

Read these as examples, not as a complete or permanent list. Auto mode's guardrails are still evolving, so what gets blocked and what gets allowed can change, and the Claude Code docs carry the current block and allow lists.